**Four questions to ask before sending material for Claude to cite**

The citations feature of the Claude API returns the exact passages that support Claude's claims. It works through the Messages API on all active models and is not available in Managed Agents. How the material is packaged determines what a citation can point to, and these questions help settle the packaging.

**Is a sentence the right unit?** For ordinary prose it usually is. Plain text documents and PDF documents are both split into sentences automatically, so they need no preparation. A PDF must have extractable text, because Claude can't cite images or a scan that contains only images.

**Does the material have its own units?** A packing list, an interview transcript, specially formatted text, or anything that needs finer-grained citations fits a custom content document best. You supply a list of text blocks, and the API leaves your divisions as they are. One block equals one chunk, and a chunk is the smallest piece Claude can cite. If you put a whole recipe in one block, a citation can't narrow to a single step; if each step has its own block, it can.

**Will the same file be cited again and again?** Upload it one time through the Files API. Later citation requests refer to it by `file_id`, the `id` that the upload returns, with a source of the form `{"type": "file", "file_id": file_id}`.

**Does the text come out of a retrieval system?** In retrieval-augmented generation (RAG), a search step finds passages and hands them to the model. The Claude API accepts such search results as first-class content blocks, and citation support is built into them.